Other terminals never see the environment variables that you change while setting up admin access with the `ant` CLI for the Claude API. The effects of `unset ANTHROPIC_API_KEY` and `export ANTHROPIC_AUTH_TOKEN` are confined to the one shell where you typed them, so that shell is the place to reverse them. You can close it. If you would rather carry on working there, set `ANTHROPIC_API_KEY` again (when you use it) and unset `ANTHROPIC_AUTH_TOKEN`.